To keep an API key out of the transcript during a tau2-bench install, Claude Code is told to test for it with code:

```bash
python3 -c "import os; print('set' if os.environ.get('ANTHROPIC_API_KEY') else 'missing')"
```

A `missing` result means copying `.env.example` to `.env` and leaving the user to edit the line, with no offer to fetch the key from elsewhere. A `set` result means writing it into `.env` through a short Python string replace on the placeholder, with the value never printed. Having the user paste the key into chat, or using `echo` or `printf` on it, is ruled out. The rules come from Anthropic's `rightmodel/TAU_BENCH_SETUP.md`.